**Q: Python, Claude Agent SDK. Minimal code to define a subagent?**

Import `query`, `ClaudeAgentOptions` and `AgentDefinition` from `claude_agent_sdk`. Then pass `agents` a dict that maps each subagent's name to an `AgentDefinition`. A subagent is a separate agent instance that the main agent spawns, and Claude invokes it through the `Agent` tool.

```python
import asyncio
from claude_agent_sdk import query, ClaudeAgentOptions, AgentDefinition


async def main():
    async for message in query(
        prompt="Review the authentication module for security issues",
        options=ClaudeAgentOptions(
            allowed_tools=["Read", "Grep", "Glob", "Agent"],
            agents={
                "code-reviewer": AgentDefinition(
                    description="Expert code review specialist. Use for quality, security, and maintainability reviews.",
                    prompt="You are a code review specialist.",
                    tools=["Read", "Grep", "Glob"],
                    model="sonnet",
                ),
            },
        ),
    ):
        if hasattr(message, "result"):
            print(message.result)


asyncio.run(main())
```

The dict key, `"code-reviewer"`, is the subagent's name. Add more keys to define more subagents in the same call.